Daniel, a security engineer at a publishing house, has been handed a ticket to route the company's Claude prompts through its security server. Before starting, he needs to know whether the company qualifies and whether he can do the work from his own account.

The feature he needs is Anthropic's inference hooks, which hold each governed prompt in claude.ai, Cowork, and Claude Code for an allow or deny verdict from the organization's AI security server. Two conditions apply. As announced on August 5, 2026, inference hooks are in beta for Enterprise organizations, so the publisher must have an Enterprise account. Setup also needs the Owner or Primary Owner role. If Daniel holds neither role, he has to bring in a colleague who does.